**Isn't the simulator view in Claude Code Desktop just a read-only video of what Claude does?**

No, the iOS Simulator pane is interactive. On a simulated iPhone or iPad, click and drag on the device screen to tap and swipe, either while Claude works or between tasks. You and Claude drive the same device, so avoid tapping while the **Claude is using this device** badge is showing.

The pane is in public beta in Claude Code Desktop on macOS. It is available on Pro, Max, Ultra, Team, and Enterprise plans, except in Enterprise organizations with a HIPAA configuration enabled, and it isn't available if you use a third-party provider.